**Connection lifecycle of `mcpServers` entries**

The two kinds of entry in a Claude Code subagent's `mcpServers` field connect differently. An inline server, one defined fully in the agent file, is connected when the subagent starts, provided the trust rule for the agent file's folder allows it. It is disconnected once the last agent using it finishes. A string reference, which names a server already configured in the session, shares the parent session's connection.